**Question: I assumed a delegation message passes my authority down the chain, the way a manager's go-ahead would. Doesn't the subagent inherit it under `auto`?**

It doesn't. In a Claude Managed Agents (beta) multiagent session, each subagent works in a separate thread, and under the `auto` tool permission, where the server decides on tool calls, nothing in that thread counts as your intent. Your client posts no messages there, and what the coordinator agent writes to the subagent doesn't count either. If you want a bulk file rename treated as your request, put it in a `user.message` or a `user.define_outcome` description on the primary thread.

The delegation text is not invisible, though. The server can read it, and it can influence a decision, even toward allowing the call.